**`importThirdPartyHistoryIntoOrgUUID`**

`importThirdPartyHistoryIntoOrgUUID` is set for either Claude Desktop migration option, moving everyone from a cloud provider to Claude Enterprise or letting users switch. Its value is the **Organization ID** from **Organization settings > Organization and access**, without braces, and without quotation marks in the registry or a profile. On Windows, run this in an elevated PowerShell window:

```powershell
reg add "HKLM\SOFTWARE\Policies\Claude" /v importThirdPartyHistoryIntoOrgUUID /t REG_SZ /d "YOUR-ORGANIZATION-UUID" /f
```

On macOS, add it to a custom settings payload for the preference domain `com.anthropic.claudefordesktop`:

```xml
<key>importThirdPartyHistoryIntoOrgUUID</key>
<string>YOUR-ORGANIZATION-UUID</string>
```